To enable fast mode remotely for a Claude Code session hosted by the Desktop app or by a Remote Control server, skip `/fast on`. Open the model menu at claude.ai/code and use the **Fast mode** switch. Look at what fast mode costs before flipping it, since the change takes effect immediately, and confirm that the machine's session is on Claude Code v2.1.340 or newer, which the switch requires.